**Comparing temporal-developer, temporal-ops and temporal-serverless**

The marketplace listing for the Temporal plugin for Claude, found at claude.com/marketplace/plugins/temporal, presents it as covering the whole Temporal lifecycle. By that description, the plugin spans application development, use of the Temporal CLI, the running and management of Temporal Server, and work with Temporal Cloud. Three of its skills compare as follows.

| | temporal-developer | temporal-ops | temporal-serverless |
|---|---|---|---|
| Purpose | Develop, debug and manage | Administer and diagnose | Deploy and operate |
| Subject | Temporal applications | Running Temporal Cloud or self-hosted Temporal Server environments | Temporal Workers |
| Technology named | A Temporal SDK | The CLI tools `temporal` and `tcld` | AWS Lambda, driven by the Worker Controller Instance (WCI) |

The sharpest boundary lies between the first two columns. The temporal-developer skill is intended for users who are building workflows, activities or workers with a Temporal SDK, across Python, TypeScript, Go, Java, .NET, Ruby and Rust. By contrast, temporal-ops is described as acting through the command line and "not SDK code". Creating, reading, updating and deleting namespaces, handling Cloud capacity/APS and rotating API keys are among its operations.

Workers come up in two of the skills, in different roles. Building a worker with an SDK is a case for temporal-developer. Deploying and operating Workers on serverless compute is the role of temporal-serverless, which is meant for conversations in which the user mentions terms such as "serverless worker" or "Temporal serverless".